Sending `inference_geo: "global"` from a Claude Platform workspace that was carried over from the legacy US-only opt-out returns a 400 error, because migration left `"us"` as the only permitted geo. An organization whose data residency requirements have since changed, and that wants the better performance and availability of global routing, fixes this in the workspace's inference geo settings. It adds `"global"` to `allowed_inference_geos` and sets `default_inference_geo` to `"global"`, since the default must be one of the allowed geos.